# Who runs a tool call on a self-hosted Claude Managed Agents server

Three parties take part in a session on a self-hosted Claude Managed Agents server: the server, a worker, and your code. The worker serves the session's environment and runs the agent's built-in tools, such as `bash`.

Work begins as soon as a session has its first message. With the Python SDK, one request creates the session and delivers that message:

```python
import os

from anthropic import Anthropic

client = Anthropic()

session = client.beta.sessions.create(
    agent=os.environ["AGENT_ID"],
    environment_id=os.environ["ENVIRONMENT_ID"],
    initial_events=[
        {
            "type": "user.message",
            "content": [{"type": "text", "text": "Count the files in the working directory."}],
        },
    ],
)
print(session.id)  # starts with sesn_
```

When a `session.status_idle` event has a `stop_reason.type` of `requires_action`, the session is paused for a tool call. The kind of call determines which party ends the pause.

**Your code ends it** when the call is a custom tool call or a request to confirm a tool call. Nothing else can supply that answer.

**A worker ends it** when the tool is one that workers run. A `bash` call ordinarily causes no pause. The exception arises when about 3 minutes pass with no worker taking the call, and then the session stays paused until a worker returns the result. Your code has nothing to send. It holds the stream open, and the turn continues once a worker runs the call.

These pauses explain the exit rules for a loop that reads session events. An idle event ends the loop only if its stop reason is something other than `requires_action`, while `session.status_terminated` always ends it. A `session.error` event is reported and reading continues, since the server can retry a failed model call and complete the turn.